Names such as `jira_mcp` and `stripe_mcp` fit the pattern `{service}_mcp`, which Anthropic's mcp-builder skill requires for Python MCP servers. A finished server should also concentrate on the most important and valuable tools, and every one of those tools needs a descriptive name and documentation. These three checks, on server naming, focus and tool description, belong to the Implementation Quality group of the checklist in the skill's Python MCP Server Implementation Guide.

```python
mcp = FastMCP("stripe_mcp")
```